**I'm the Owner of our Claude Team organization and I ticked "Use a different name on invoices." I assume that's all and the company name gets filled in for me?**

There is one more step. After checking "Use a different name on invoices", enter your company name in the "Bill to" field, which ensures the name is reflected correctly on your Claude Team plan invoice. You do both while adding or updating the payment method in Organization settings > Billing, and it's an organization Owner who should make the change. Billing detail updates affect future billing cycles only, so expect the company name on upcoming invoices and not on ones that were previously completed.